# A ranked table compared with a sensitivity analysis

A trade study can be read in two ways: through its ranked table of weighted totals, or through a sensitivity analysis that varies the criterion weights behind those totals. The trade-study-report skill in the Claude for Manufacturing plugin sets out what each one can show.

**The ranked table.** Each option's weighted total has the look of an objective result. According to the skill, it is arithmetic on numbers that someone typed in, and the weights among those numbers are a judgment call presented as a fact. One person set cost at 30% and weight at 25%, and another reasonable person in the same room might have chosen 28 and 27.

The table can also order options that are not really separated. When two rows differ inside their own noise floor, meaning by less than the precision of the scores justifies, the skill describes the table as technically ordered and practically meaningless. It holds that presenting such a result as a clean win is worse than calling it a toss-up.

**The sensitivity analysis.** Where the table reflects one set of weights, the analysis covers a plausible range of them and answers four questions:

- Does the winner change?
- At what weighting does it flip?
- Which criterion is the decision actually sensitive to?
- Is there an option that never wins under any plausible weighting?

The skill tells Claude to answer all four across the range of weights that a reasonable reviewer would consider.